Suppose you need Claude Code to stop loading one MCP server, and that server arrives through `managed-mcp.json`, through `managedMcpServers`, or as a claude.ai connector that Claude Code fetches itself. A denylist entry can block it in all three cases. The entry belongs in managed settings, which an organization deploys, or in your user settings, and it applies to matching servers that Claude Code itself loads. The key that holds this denylist is `deniedMcpServers`.